**Q: My MCP OAuth vault credential uses `client_secret_post`. If I send a new secret tagged `client_secret_basic` in a Claude API update, that flips it over to Basic auth, right?**

No, the method stays as it was. When you replace the OAuth `client_secret` through the beta Update a Credential endpoint (`POST /v1/vaults/{vault_id}/credentials/{credential_id}`), the credential keeps its current `token_endpoint_auth` type, even if the `type` sent with the secret is the other one. Your credential would store the new secret and continue with `client_secret_post` (POST body authentication at the token endpoint) instead of moving to `client_secret_basic` (HTTP Basic authentication). There is also a precondition: replacing the secret in `auth.refresh.token_endpoint_auth` requires a credential that already uses one of those two methods.